Activity Feed entries in Anthropic's Compliance API become queryable within 1 minute of the event they describe. Two groups fall outside that timing: some activities of type `ccr_session_deleted` take longer to appear, and Security posture activities can take longer as well. Once recorded, an activity has a retention period of 6 years.